**How much code does this vendor actually handle?**

A procurement analyst at an insurance firm is filling in a comparison sheet of code security vendors. One column asks for a rough measure of scale, and he needs a figure he can attribute to someone.

For Checkmarx, the figure appears in its Claude Marketplace listing, which says the platform scans trillions of lines of code each year. Checkmarx is an application security platform that security and development teams use to find, prioritize, and fix vulnerabilities before code ships.

When he enters the number, the analyst should record it as the listing states it: trillions of lines, measured per year, and a claim made in Checkmarx's own marketplace listing. The listing gives no exact count beyond "trillions of lines of code each year," so the sheet should keep that wording instead of a more precise total.